Before approving a deployment, a backend reviewer wants to trace what happens between a user starting an agent session and a container appearing to run it. He needs the actual calls, in order.

In the Daytona demo of the anthropics/claude-quickstarts repository, that path lives in `daytona_webhook.py`, a FastAPI app. It receives Anthropic's `session.status_run_started` webhook and verifies it, then drains the work queue of the self-hosted environment, which is the queue of sessions waiting for the operator's own infrastructure. The two SDK calls involved are:

```python
client.beta.webhooks.unwrap()
client.beta.environments.work.poller(drain=True, auto_stop=False)
```

The first checks the delivery, and the second claims the queued work. For each session it claims, the app creates a Daytona sandbox, uploads `sandbox_runner.py` into it and starts that script.